### Costing an overnight job that reuses one long prompt

**Question.** We plan to summarize thousands of support tickets nightly through the Message Batches API, and a separate live endpoint reuses the same long cached instructions. I've only got base token prices. Where do the batch and cache numbers come from?

**Answer.** Both are in the full price list on the Claude Platform Pricing page, https://platform.claude.com/docs/en/about-claude/pricing, which includes batch discounts and prompt caching rates. Batch API requests are 50% off input and output. Cache read pricing differs by model, so look up the one you call. On Claude Sonnet 5.5, a cache read costs $0.10 per million tokens (5% of its $2 base input price), a 5m cache write costs $2.50, and a 1h cache write costs $4.